A legal-drafting product connects its agent deployment to an authorization service that the team wrote. One rule lets interns use a shared memory store but blocks a single part of it. The team is planning a return to 0.18.0.

That partial rule would never be consulted. Self-hosted Claude Managed Agents releases 0.18.0 and earlier ask your own authorization service about a whole resource, such as a memory store. They never ask about a resource's parts, so a rule that denies only a part has no question to answer.

The remedy is to widen the denial before the rollback: where your rules deny just a part, deny the entire resource. For this product, the team changes the intern rule to block the whole memory store, and then rolls back. The change is made in the authorization rules, outside the old release's configuration files.